Step one of the upgrade checklist at a recycling company is to verify the release before installing it. The technician's admin workstation can reach the container registry, yet the verification step cannot finish, and the upgrade to the link between Claude and the collection-route tools is waiting.

Verifying the MCP tunnel stack for Claude Enterprise uses cosign, and cosign needs two destinations on outbound 443 TCP:

- `us-docker.pkg.dev`
- `tuf-repo-cdn.sigstore.dev`

A firewall that allows only the registry leaves out the second host, so that is the rule to check. Both hosts are used for verification before an install or an upgrade. The technician requests the missing rule for the machine that runs cosign and notes in the checklist that each future install or upgrade verification needs both hostnames.